To let code written by Claude query your database, a Claude API request needs two entries in `tools`: the code execution tool and your own tool, marked as callable from code. This setup is programmatic tool calling, shown here in the Python SDK with `claude-opus-5-6`:

```python
client = anthropic.Anthropic()

response = client.messages.create(
    model="claude-opus-5-6",
    max_tokens=4096,
    messages=[{"role": "user", "content": "Compare revenue for the East and West regions"}],
    tools=[
        {"type": "code_execution_20260120", "name": "code_execution"},
        {
            "name": "query_database",
            "description": "Run SQL on the sales database. Returns rows as JSON objects.",
            "input_schema": {
                "type": "object",
                "properties": {"sql": {"type": "string"}},
                "required": ["sql"],
            },
            "allowed_callers": ["code_execution_20260120"],
        },
    ],
)
```

The marking on `query_database` is its last line, `"allowed_callers": ["code_execution_20260120"]`.